On the Claude API's Start usage tier, one set of limits allows 4,000 requests, 500,000 input tokens, and 100,000 output tokens per minute. Build raises these to 10,000, 1,500,000, and 300,000, and Scale to 13,000, 4,000,000, and 800,000. These figures apply to Claude Fable 5.2 alone and, as a separate allowance, to Claude Fable 5.1 and Fable 5 together. They do not apply to Claude Mythos 5.2, Mythos 5.1, or Mythos 5, which have a shared set of limits of their own.